**Zoho Projects (Claude marketplace listing)**

Zoho Projects is an MCP (Model Context Protocol) connector listed in Anthropic's Claude marketplace at claude.com/marketplace/plugins/zohoprojects. Its listing describes the job in one line: "Control Zoho Projects data and task operations through MCP tools." A user who wants the connector opens that listing and selects "Add to Claude", a link that opens in a new tab.